The `total` in a paged FHIR patient search can come from its own count query instead of the number of items on the current page. Anthropic's Claude for Healthcare plugin shows this in the pagination reference of its `fhir-developer` skill, where the returned Bundle's `total` is filled by `db.count_patients(name=name)`. The surrounding code is an async handler for `@app.get("/Patient")` that accepts `name`, a page size `_count` defaulting to 10 and a starting index `_offset` defaulting to 0. Its name is `search_patients`.

```python
@app.get("/Patient")
async def search_patients(name: str = None, _count: int = 10, _offset: int = 0):
```

```python
"type": "searchset",
"total": db.count_patients(name=name),
```